An AI security server used with Claude Enterprise Inference hooks can answer badly in three ways that push the circuit breaker toward tripping and stopping enforcement (shadow mode excepted). Missing the configured timeout produces `DlpWebhookTimeoutError`. Replying 200 with an invalid verdict, or with a body above 64 KiB, produces `DlpWebhookResponseError`. Sending a redirect or any other non-200 status produces `DlpWebhookStatusError`. In **Recent errors**, that last type may also display the returned status next to the size of Anthropic's request body, as in `HTTP 413` · `1.3 MB`.